A translational scientist is drafting a risk note on whether patients' immune systems might react against a designed protein drug. Colleagues disagree about whether impurities or the sequence itself matter more.

The thresholds reference of Anthropic's binder-gauntlet skill cites the immunogenicity risk assessment consensus of Jawa et al. (Front Immunol 2020). That consensus holds that the root cause of anti-drug antibodies is a T-cell-dependent response, whatever the driver. The drivers it names are aggregates, host-cell proteins, impurities, immune modulation from target engagement, and the sequence of the drug itself. Both of her colleagues' concerns are on that list.

For computational screening, the reference names two HLA-II (class II human leukocyte antigen) predictors: NetMHCIIpan 4.x from DTU, which comes under an academic licence, and the IEDB tools.